Discovering what a Redshift warehouse contains, from databases down to columns, is handled by four Redshift Data API actions described in Anthropic's claude-tag-plugins redshift-api reference. Database names arrive as `{"Databases": ["dev", "prod", ...]}` from `ListDatabases`. Schemas, filtered by `SchemaPattern`, come from `ListSchemas`. Each table's `name`, `schema` and `type` come from `ListTables`, given `SchemaPattern` and `TablePattern`. A `TableName` with a `ColumnList` of ColumnMetadata objects comes from `DescribeTable`, given `Schema` and `Table`, and a wide table may need several pages. All four take the connection fields and paginate with `MaxResults` and `NextToken`; together they are called the catalog actions.